The respond request of Anthropic's Safety Cases API (beta) behaves in two ways once a Safety Case has been answered:

| Next request | Result |
| --- | --- |
| Identical response | 200, with nothing changed |
| Any other valid response to the closed case | 400, with `error.details.error_code` set to `case_closed` |

The first row is what makes retries safe. The second shows that a retry has to carry the same content as the original.